**Q: With the Descript plugin for Claude, I assume Claude spits out a finished video and I can't touch it afterward. Right?**

No. The edits happen inside a Descript project, and you can open that project and finish the work by hand. The editing itself is done by Underlord, which is Descript's AI editor. You direct the work from Claude by describing what you want, and Underlord makes each edit in the project, where it stays available for your own adjustments.